**Q: We deliver our config from a bootstrap server, and users have to approve the search helper script before it takes effect. Why, and can we avoid that?**

That is the default in Claude Desktop on 3P. In a `managedMcpServers` entry, `headersHelper` (the script that prints the auth header) and `headersHelperArgs` (its arguments) require consent when a bootstrap server delivers them: the value applies only after the user approves it.

Approval is skipped if machine-scoped device management set that bootstrap server's address. The `trustBootstrapDelivery` key overrides the default as well. You can also deliver the values another way, because a `headersHelper` or `headersHelperArgs` value set in an MDM profile, the local configuration file or the Enterprise Admin Console needs no approval.